A busy associate general counsel is tired of summaries that paste in whole email threads and list items without saying why they matter. He wants something short that tells him what to do. The `/brief` skill in Anthropic's legal plugin, which produces daily, topic and incident briefings, sets two general standards that speak to this.

First, briefs should be actionable: "every item should have a clear next step or reason for inclusion". Second, briefs should be concise, and the skill tells Claude to link to source materials rather than reproduce them in full. Under these standards, a counterparty's reply on an active negotiation would appear in his `/brief daily` output with a next step or a reason for being there, plus a link to the message in place of its full text. He can follow the link when he needs the detail.